# Questions from a first week with Claude Code's Bash sandbox

Bash sandboxing limits where Claude's shell commands can write and which websites and servers they can contact.

**How can I tell that it's working?**
Have Claude attempt two things that the sandbox blocks. Start Claude Code in a sandboxed project, in any folder except your home folder, which is the target of the first command. Switch to the Manual permission mode and ask Claude to run:

```bash
touch ~/sandbox-probe
curl --noproxy '*' https://example.com
```

Approve each command if asked, but answer **No** to any request to rerun one unsandboxed. Both should fail.

**Why does the check need Manual mode?**
Other permission modes can approve Claude's request to rerun a command outside the sandbox, and the rerun can then succeed.

**Are my credentials hidden once the sandbox is on?**
Partly. Claude Code v2.1.341 and later hide common credential locations by default. A sandboxed command can still read credential files kept elsewhere and can see secrets that you exported as environment variables. Deny each such file, folder and variable in `sandbox.credentials` in `~/.claude/settings.json`.

**I haven't allowed any hosts. Is the network closed?**
Not by default, because your permission mode decides what happens with hosts you haven't allowed. Setting `sandbox.network.strictAllowlist` to `true` in `~/.claude/settings.json` refuses them with no prompt.

**How do I stop sandboxing in this project?**
Open `/sandbox` and choose **No sandbox** on the **Mode** tab. You may not see that choice if both of these apply: your administrator enabled `allowManagedDomainsOnly`, and your own `~/.claude/settings.json` is where sandboxing was turned on.